The subpoena-triage skill in the litigation-legal plugin of Anthropic's claude-for-legal repository does not validate rules across jurisdictions. Its Step 0, the rule research step, produces the operative rule for the subpoena at hand. The skill does not independently confirm that rule's currency (whether it is still up to date) or its local variants. For that reason Claude is told to flag the rule for counsel verification before acting.